**Troubleshooting: usage continues in the default workspace despite its spend limit**

*Symptom.* You placed a monthly spend limit on your Claude Platform organization's default workspace, the workspace that every organization has, and some activity there is neither counted against the limit nor stopped by it.

*Cause.* A spend limit on the default workspace might miss certain usage. The affected kinds include:

- usage from the Claude Console, such as playground
- Claude Managed Agents sessions
- Claude Code or Claude Desktop usage, when a member signs in with a Claude Console account and uses the default workspace

All of this usage is subject to your organization's spend limit.

*Check whether the traffic is really in the default workspace.* For a Managed Agents session, read the `anthropic-workspace-id` header from the response that created it. The accessors that read this header on Messages API responses work on the Managed Agents APIs as well. Then send the ID to Get Workspace in the Admin API, authenticated with an Admin API key. A result containing `"name": "Default"` confirms the default workspace.

*Check the limit itself.* Open `platform.claude.com/spending/spend-limits` in the Claude Console, select the workspace in the dropdown menu under **Workspace limits**, and look at **Monthly spend limit**. The **Set limit** or **Adjust limit** button next to it changes the cap.

*Related symptom: no spend limit is offered.* On Claude Models on Google Cloud (Anthropic managed) and on Claude Platform on AWS, the default workspace cannot have a spend limit, because the feature is unavailable for it on those two platforms.